**App Store and Apple Maps campaigns from Claude**

Campaigns on the App Store and Apple Maps belong to Apple Ads, the platform previously known as Apple Search Ads. A user who wants to work from Claude on those campaigns, or on the ad accounts, ad groups, keywords, negative keywords, ads and creatives around them, can look to the OG Ads Manager plugin. Its marketplace listing assigns this work, done with Opus Growth, to the `apple-ads` component.